**The plugin I'm recommending is one of Anthropic's official ones. My VS Code install link is getting long, so can I drop the marketplace bit?**

You can. When the `marketplace` parameter is omitted from the Claude Code VS Code extension's `install-plugin` URL, it defaults to `anthropics/claude-plugins-official`, which is Anthropic's official marketplace. These two links therefore point to the same plugin:

```text
vscode://anthropic.claude-code/install-plugin?plugin=code-review
```

```text
vscode://anthropic.claude-code/install-plugin?plugin=code-review&marketplace=anthropics/claude-plugins-official
```

Keep `plugin`, because that parameter is required. For a plugin from any other marketplace, include `marketplace` and set it to the marketplace's source: a GitHub `owner/repo`, an `https://` URL, or a git SSH address.